Sorting is broken on a ski resort's lift software dashboard. Parallel agents review the code and label problems "urgent", "minor-ish" or "worth a look", and some of them skip the overview that the top of the dashboard displays.

A fixed vocabulary in the tool schema fits here. Anthropic's orchestration mode example for the Claude API, written with the Python SDK, gives its subagents (parallel agent loops, one per subtask) a `report_findings` tool that returns results as structured JSON. Inside each finding, `severity` is a string limited to four values:

```python
"severity": {
    "type": "string",
    "enum": ["high", "medium", "low", "info"],
},
```

The tool's top-level object declares `"required": ["summary", "findings"]`. `summary` is a string described as "Two or three sentences of synthesis", and `findings` is an array of objects, each requiring `claim`, `evidence` and `severity`. The dashboard can sort on the four levels and put `summary` in its header.